Sam administers submissions for a small legal-tech firm, and a developer has handed him a plugin repository he didn't write. He selects **Validate** in the Claude plugin directory's developer portal and gets one line, **Couldn’t validate that repository**, with no hint of what is wrong.

Three different checks produce that same error, and the message doesn't say which one applies, so Sam goes through each:

1. File names: valid on both Windows and macOS, with no colons, trailing dots or spaces, device names like `prn`, or names differing only by capitalization.
2. Plugin path: folders named with letters, digits, dots, hyphens, and underscores only, entered with the repository's capitalization.
3. `.gitattributes`: no `export-ignore` or `export-subst` anywhere, and no `filter` or other content-rewriting attributes at the root, above the plugin folder, or inside it.